A `github_repository` resource mounts a GitHub repository into the container of each session created from a Managed Agents deployment. It appears in the `resources` array of the beta Claude API request `POST /v1/deployments`. The `url` field gives the repository's GitHub URL. The `authorization_token` field holds the GitHub token used to clone it, which private repositories require and public ones can go without. If `mount_path` is not set, the repository is placed at `/workspace/<repo-name>`.

```json
{
  "type": "github_repository",
  "url": "https://github.com/example-org/private-repo",
  "authorization_token": "<github-token>"
}
```